**I'm writing a wrapper script that runs inside a self-hosted Claude Code session. Do I have to build full JWT verification into it?**

You don't have to. Verification of `CLAUDE_CODE_SESSION_ACCESS_TOKEN`, the signed token that each session in a Claude Code self-hosted environment receives, happens in one of two places. A wrapper script running inside the session can use the decoder built into the runner binary. A service elsewhere on your network verifies the token cryptographically against the keys that Anthropic publishes.

So your wrapper can rely on the runner's decoder, while any internal service that accepts the token over the network does the signature check against Anthropic's keys. Self-hosted environments are in public beta on Team and Enterprise plans.